**`notifications/progress` and `notifications/message` on MCP tasks**

`notifications/progress` and `notifications/message` are two Model Context Protocol (MCP) notifications that the Tasks Extension (SEP-2663, created 2026-04-27) excludes from tasks, the asynchronous handles that a server can return for `tools/call`. Both MUST NOT be sent on the `subscriptions/listen` stream for a task, which is the stream a client requests in order to receive task status notifications. Beyond that stream, SEP-2663 does not support either notification on tasks in general.